"How many of these recipes have no author, and can I fix them without writing a script?" asks the editor of a cooking website whose content sits in MongoDB. The MongoDB Atlas plugin for Claude covers both halves of that question under the feature its listing calls "Query and manage data." For reading, the plugin can run finds, aggregations and counts, so the editor can count the affected recipes and find them. For changing data, it can insert, update or delete documents, so she can update those records. The plugin can also create collections and indexes, which applies if she decides to keep author profiles in a new collection. She makes each of these requests to Claude in natural language.